**Text touching the screen edge after a style change**

For a cleaner look, Mei removed the outline from her museum's ticket widget. On phones, the prices now press against the edge of the screen, although she changed no spacing.

Her widget is an inline MCP App, an interactive interface within Claude's conversation, and she set `_meta.ui.prefersBorder` to `false`. In borderless mode, content runs edge-to-edge with no host padding. Before the change, the bordered card's built-in padding absorbed most of the safe area insets, the distances that keep content clear of obscured regions and within the chat screen's margins. That padding had been hiding the fact that she ignored them.

Without a border, honoring the insets is essential. Mei reads the pixel values in `hostContext.safeAreaInsets.{top, right, bottom, left}` and applies them as padding on the widget's root container.